**Aren't `CacheControlEphemeral` and the `StructuredMessage` classes beta types?**

*I've been hunting for them in the beta packages of Claude's Java SDK, since they sounded like newer features. No luck so far.*

Look in the non-beta package. The Claude API Java SDK puts `CacheControlEphemeral` and the `StructuredMessage*` classes (the family whose names begin with `StructuredMessage`) in `com.anthropic.models.messages`. `Model`, `TextBlockParam` and `ContentBlockParam` are there too. That package is the one paired with `client.messages()`, so these types go with ordinary non-beta calls. The beta endpoint, `client.beta().messages()`, draws on `com.anthropic.models.beta.messages` instead.

```java
import com.anthropic.models.messages.CacheControlEphemeral;
import com.anthropic.models.messages.ContentBlockParam;
import com.anthropic.models.messages.Model;
import com.anthropic.models.messages.TextBlockParam;
```